`cursor` is the opaque pagination token of the Glean `/rest/api/v1/search` endpoint, which the enterprise-search skill in anthropics/claude-tag-plugins calls. A request for page 1 omits it. Each response that has a following page returns a `cursor`, and the client passes that value back verbatim to get the next page. On the last page the field is absent. Alongside it, the boolean `hasMoreResults` states whether another page exists. Both values can be read from a response like this:

```bash
jq '{cursor, hasMoreResults}'
```